Weeks of working out a personal workflow used to face each new hire in Anthropic's sales organization. By the company's June 5, 2026 account, a newcomer can instead start the first day with 20-plus skills that come connected to Gmail, Google Calendar, Google Drive, BigQuery, Salesforce, Gong and Intercom. Those skills arrive through a single install: the internal Sales plugin for Claude Cowork, which go-to-market product manager Jared Sires put together.